Who still needs their Claude account? Aisha, an identity administrator, answers that by emailing managers a list of names. Staff use Claude Enterprise, developers use Claude Platform, and she cannot tell which accounts have sat unused for months.

C1.ai integrates with the Claude Compliance API to bring identity governance to both Claude Enterprise and Claude Platform. It provides usage-informed access reviews, dormant-account detection and automated lifecycle workflows, extending the same identity governance that customers already run across the rest of their stack.

The two products are set up differently. For Claude Enterprise, the Primary Owner enables the Compliance API in Organization settings > API, and an access key is created there. For Claude Platform, Aisha contacts her Anthropic sales team. The C1.ai setup guide describes how to connect the integration.